**I own our company's Claude Team plan. My understanding is that Claude Duet had a set switch-on date for Team, but that I get a say in it. Is that right?**

Yes. In its December 10, 2026 announcement that Claude Duet was out of research preview, Anthropic set December 17, 2026 as the date the agent turns on for Team plans. Owners have two alternatives to that date: they can turn Claude Duet on sooner, or they can keep it off. Claude Duet is the proactive agent that checks connected tools such as email and calendar and picks up tasks without being asked. The regional exception announced that day covers Team subscribers too, since the EEA, the UK, and Switzerland were excluded.